An Admin API key will not work for enabling a workload identity federation rule on a workspace through the Claude API. The credential has to be an OAuth access token carrying the `org:admin` scope, which can be obtained by running `ant auth login --scope org:admin` or through a workload identity federation rule. This token requirement belongs to Add Federation Rule Workspace, the endpoint at `POST /v1/organizations/federation_rules/{federation_rule_id}/workspaces`.